**Same download error every time**

*I've hit retry maybe ten times on our Claude Desktop on third-party (3P) rollout and the identical workspace error keeps coming back. I'm guessing antivirus?*

Security software is possible, but it's the less common cause. When Claude Desktop on 3P shows the same workspace or Claude CLI download message on every attempt, look first at the equipment between the device and `downloads.claude.ai`, meaning a proxy, a secure web gateway, or a web filter. It can interfere in three ways:

- It blocks the app's requests.
- It cuts off the transfer partway. The VM workspace bundle is more than 1 GB.
- It returns its own page in place of the file.

Less often, security software on the device locks or quarantines the files that were downloaded.